The Claude Tag API's create operation for Bundle credentials accepts a secret without trying it against the outside service. A successful response from this beta API (Claude Enterprise organizations only) therefore says nothing about whether the key, password or private key is valid. Testing is a separate step: let about a minute pass, go to a Slack channel where the Claude Tag Bundle is attached, and ask Claude to use the service.